**Getting tool output back to Claude**

Once the requested tools have run, Claude needs their output in the next Claude API request. The order is fixed: Claude's own response goes in first as an `assistant` turn, and the tool output follows as a `user` turn. All `tool_result` blocks from that round travel together in the one `user` message. Both turns are added to the `messages` list that the agent loop passes to `client.messages.create`. A Python sketch for a round with a single `tool_use` block, named `block`, and its output, `result`:

```python
tool_results = [
    {"type": "tool_result", "tool_use_id": block.id, "content": result}
]
messages.append({"role": "assistant", "content": response.content})
messages.append({"role": "user", "content": tool_results})
```